"Find funders and report on grants with Claude for Nonprofits", a Claude Academy workflow, repeats one pattern in each of its steps. The user asks Claude for either research or a first draft, based on the organization's documents. The user then reviews what Claude produced before using it. The pattern applies as the nonprofit in the workflow finds funders and as it drafts a grant report.